**Q: My build tool fails under the Claude Code sandbox, and all it needs is to write to `/tmp/build`. I was about to put it in `excludedCommands`. Is that the best fix?**

There's a narrower one. When a tool only needs to write somewhere specific, add that path to `sandbox.filesystem.allowWrite`, which keeps the tool sandboxed:

```json
{
  "sandbox": {
    "enabled": true,
    "filesystem": {
      "allowWrite": ["/tmp/build"]
    }
  }
}
```

`sandbox.excludedCommands` grants much more. A command listed there can run outside the Bash sandbox with the same access to files, credentials, and hosts that you have, although it still goes through the regular permission flow. That list suits tools that don't work under the sandbox, while `allowWrite` suits a missing write location.